A founder of a two-person software company is deciding whether a search-focused plugin is worth adding to Claude. Her open questions are practical. She has no list of search terms to write for, a rival sits above her in Google for reasons she cannot see, she cannot tell whether visits are rising, and she is unsure which ads earn their cost.

The Claude marketplace listing for OpenRush, a plugin for SEO (search engine optimization) and competitor analysis, names four uses that match these questions. In its words, the plugin is "useful for finding keywords to target, seeing why a competitor outranks you, tracking your website traffic over time, or seeing which campaigns are paying off." That description is the listing's own claim. The listing says Claude can draw on live Google search results, a full search index, and her Google Search Console, Google Analytics and Google Ads once OpenRush is connected.